So that auto mode is safer when one agent session messages another, Claude Code has its permission classifier evaluate the message before it is dispatched. This check was added in release 2.1.222, listed as an auto mode safety improvement, and it applies to messages sent to other agent sessions with `SendMessage`.